**Pull requests still get automated commits**

An e-reader company's developer locks a colleague out of Claude while an odd login is investigated. An hour later, opening a pull request on GitHub still triggers the colleague's coding automation.

This is outside the reach of `POST /v1/organizations/users/{user_id}/sign_out`, the beta Claude Enterprise Admin API endpoint that signs a member out everywhere. A person's Claude Code routines that run on GitHub events or on a schedule go on starting new sessions. Claude Code cloud sessions also keep running, both on Anthropic's infrastructure and in the organization's self-hosted environments. Work in progress when the request is sent, or starting soon after, can fail, but the session itself continues.

Using **Sign out everywhere** on the Members page gives the same result, so the investigation plan should treat the colleague's routines and cloud sessions as still active after either kind of sign-out.